**Q: Quick check from someone used to Unix filesystems: in `anthropic_beta_memories` results, `/projects/foo/notes.md` and `/projects/foo/Notes.md` would count as two different paths, yes?**

Yes. Memory paths are case-sensitive, so those two are distinct. In the Anthropic Terraform provider, the `path` attribute on an `anthropic_beta_memories` item is the memory's hierarchical path within its memory store, for example `/projects/foo/notes.md`. A few other rules apply: a path always starts with `/`, it is unique within a store, and its maximum length is 1,024 bytes.